To save time, a startup's only developer considers pasting the database login and a payment provider's key into the project notes that Claude Code loads in every conversation. Those notes are the CLAUDE.md file, and Anthropic's guide "Using CLAUDE.md files" (November 25, 2025) warns against this. It says not to include sensitive information, API keys, credentials, database connection strings, or detailed security vulnerability information, especially if the file is committed to version control. The guide's reasoning is that CLAUDE.md becomes part of Claude's system prompt, so it should be treated as documentation that could be shared publicly. His practical test for each line is whether he would accept seeing it published. The login and the key fail that test and stay out of the file, as would a detailed write-up of a security hole.